A hobbyist building a model-railway layout planner spins up dozens of agent sessions against his GitHub repository over a weekend. He assumes each conversation vanishes once the agent pushes its branch, so he never writes any cleanup.

That assumption does not match Claude Managed Agents (beta, header `managed-agents-2026-04-01`). Sessions are stateful resources, whether or not they mount GitHub repositories, and their transcripts persist until the developer deletes them. Finishing the task does not remove a transcript, so clearing out the weekend's experiments means deleting them himself. Managed Agents is also not eligible for zero data retention, apart from self-hosted Managed Agents under Legacy ZDR, and is not eligible for HIPAA. These data-handling terms apply to three endpoints: `/v1/agents`, `/v1/sessions` and `/v1/environments`.